"The tests are running, I'll report back" followed by no tool call is a valid response from `claude-opus-5-6` after an application has answered `run_tests` with `status: "running"`. The application's next step is to wait for the tests and then put their result in a new `user` message, because the API keeps no connection open and doesn't track running calls. Loops written for ordinary tools miss this step. Under async tools on the Claude Messages API, neither a test for `end_turn` nor `while stop_reason == "tool_use"` is a correct exit rule.